**Q: Our setup script creates a fresh Claude Managed Agents environment whenever someone adds an agent, and now we have a pile of near-identical ones. Was that necessary?**

It wasn't. An environment config describes the sandbox, and it's reusable across agents. The agent config (tools, skills, model, system prompt) is a separate object, and each run is a session. One environment can therefore serve several agents.

Change the habit to "reuse or create": check for an existing environment first, and create a new one only when none suits the job. To judge fit, confirm that the environment's networking choice lets the new agent reach every external host it needs, including MCP servers it declares, and that `cloud` or `self_hosted` is the right type for its work.